The `except ValueError` guard in a Python manual tool loop for the Claude API catches tool-input JSON that the SDK cannot parse at all when `eager_input_streaming` is on. The exception comes from the stream iterator, so the `try` must enclose the stream and not only the final-message read. Because it fires before the `tool_use` block completes, no `tool_use_id` exists for a `tool_result`, and the handler re-issues the turn a bounded number of times.

```python
try:
    with client.messages.stream(
        model="claude-opus-5-6", max_tokens=64000, tools=tools, messages=messages
    ) as stream:
        for event in stream:
            ...
        response = stream.get_final_message()
except ValueError:
    json_retries += 1
    if json_retries > 2:
        raise
    continue
```